Lena maintains her company's outbound proxy, which forwards only the request headers on an approved list. A colleague wants to send calls through it to read a role's permissions, and Lena needs to know which headers to expect.

For the Claude API endpoint List Compliance Role Permissions (`GET /v1/compliance/organizations/{org_uuid}/roles/{role_id}/permissions`), two request headers are defined. `anthropic-version` is a string and is not marked optional. `x-api-key` is an optional string. A request can also carry the compliance API key in an `Authorization` header, as this call does without sending `x-api-key`:

```bash
curl https://api.anthropic.com/v1/compliance/organizations/$ORG_UUID/roles/$ROLE_ID/permissions \
    -H 'anthropic-version: 2026-10-21' \
    -H "Authorization: Bearer $ANTHROPIC_COMPLIANCE_API_KEY"
```

Lena approves `anthropic-version` and `Authorization`, plus `x-api-key` for callers that send it.